Most edits to an already published MCP directory listing wait for review after they are saved. The Claude Compliance API feed at `GET /v1/compliance/activities` records a save of the listing, or of the information kept for its review, as `action` `edited`. Sending a draft listing for review is recorded as `submitted`, and throwing away an edit before it was published is recorded as `pending_edit_discarded`. All three values appear on the `mcp_directory_server_updated` activity.